A sales director at a logistics firm notices that her reps finish each call and then spend time typing notes, updating customer records and writing emails before they dial again. She already has call recordings turned into text, but the text only adds more to read.

Attention built its product for this problem. The company offers a platform of AI agents that automates the administrative layer of sales: updating fields in the CRM (the system that holds customer records), writing follow-up emails and logging notes after calls. Anthropic's case study on Attention describes the aim as "Not just transcription, but action." For organizations running thousands of calls, the case study says, the accumulated admin becomes a serious drag on revenue. Attention uses Claude, through the Claude Platform, as the reasoning engine of the product.